**Has Claude Opus 3 really been switched off?**

*I remember `claude-3-opus-20240229` staying up for months after the warning, so I never got around to changing my writing tool. Do I have to?*

Yes, the tool needs a new model ID. Your memory fits the dates: Anthropic deprecated Claude Opus 3 on June 30, 2025, and a deprecated model stays functional until its retirement. That retirement came on January 5, 2026, a little over six months later. A retired model is unavailable, and on the Claude API the Messages API returns a 404 `not_found_error` for it. Replace the ID with `claude-opus-4-8`, the recommended replacement, and try your usual prompts on it to see how it handles them.